Tracing content that Anthropic personnel accessed back to its owner relies on a few identifiers in the Compliance API Activity Feed. The organization appears twice, as an `org_...` value in `organization_id` and as a UUID in `organization_uuid`. The workspace is in `workspace_id`, which can be null. A `uprof_...` value in `user_profile_id` shows up only for accessed or preserved content created under a user profile. All of these, plus the activity's own unique `id`, belong to Access Transparency's `anthropic_access` activity.